`stop_reason` is a top-level field of a Claude Messages API response, and it is the one to check in tool-use loops, where a script sends tool results back to Claude over repeated requests. Because it sits at the top level of the JSON, the `jq` path is simply `.stop_reason`. With the cURL output stored in the shell variable `response`:

```bash
stop_reason=$(echo "$response" | jq -r '.stop_reason')
```